# Timeline of a running process: the Zoom plugin's S2S OAuth with Redis example

The Zoom plugin, partner-built for Claude and kept in Anthropic's knowledge-work-plugins repository, offers an Express example that caches a Server-to-Server (S2S) OAuth token in Redis. One run of that app unfolds as follows.

**Startup.** `index.js` loads `dotenv`, calls `redis.connect()` and enables `express.json()`. It mounts the token middleware `tokenCheck` ahead of the `/api/users` and `/api/meetings` routers, then listens on `process.env.PORT` or 8080.

**First request.** A call reaches `/api/users`, and `tokenCheck` runs `redis.get('access_token')`. With no such key present, Redis returns null, so the middleware calls `getToken()`. That function POSTs to `https://zoom.us/oauth/token` with the `Content-Type` `application/x-www-form-urlencoded` and a body of `grant_type: 'account_credentials'` and `account_id: ZOOM_ACCOUNT_ID`. The new token is cached with `setToken`.

**The call to Zoom.** The users route builds on the base URL `https://api.zoom.us/v2`, calling `/users` to list users and `/users/{userId}` to get one. Should the call fail, the route replies with the upstream status code, or 500 if there is none, along with a message and the error data.

**Later requests.** While the key exists, `redis.get('access_token')` returns the token and `getToken()` is skipped. Once the key is gone, the next request repeats the fetch.

**Shutdown.** On `SIGTERM` or `SIGINT`, the `cleanup` function runs `redis.del('access_token')`, closes the server, quits Redis and exits the process.